**"Claude Code Hanging After Enabling Telemetry"**

"Claude Code Hanging After Enabling Telemetry" is an entry in the troubleshooting guide of Anthropic's `claude-code-monitoring-guide` repository. It covers the case in which Claude Code becomes unresponsive once telemetry has been enabled, and it suggests three steps. The first is a clean installation through npm, the second is clearing the Claude Code cache and config, and the third is restarting Claude Code with a fresh configuration.

```bash
npm uninstall -g @anthropic-ai/claude-code
npm install -g @anthropic-ai/claude-code
rm -rf ~/.config/claude-code/
```